A package with at least 500 dependent repos, at least 100 dependent packages, or at least 200,000 combined monthly downloads is one that other developers build on. The download count can come from any registry, such as npm, PyPI, crates.io, RubyGems or a similar one. Someone who maintains packages meeting one of these marks falls under "maintainers and library authors," a group that Anthropic invites to apply to its Claude for Open Source Program for 6 free months of Claude Max 20x.